# Troubleshooting: no maps or image results in Claude on an Enterprise plan

**Symptom.** People in an organization on a Claude Enterprise plan ask Claude about places or ask to see pictures, and no maps or image search results appear.

**Likely cause.** Enterprise plans ship with maps and image search results off by default. If nobody has enabled them, their absence is the expected state and not a fault.

**Fix.** Ask an Owner or Primary Owner of the organization to go to Organization settings > Capabilities and enable the features. Those two roles are the ones that can make the change.

**What changes after the fix.** Activating the features means that some data is shared with third-party services. For maps and weather content, which Google Maps powers, Google receives users' IP addresses so that it can return relevant results. Google also receives location data, but only from users who have consented to that.

**Follow-up: "I never agreed to share my location. Does Google still get anything when Claude shows me a map?"** Yes. Consent determines whether location data is passed on. The IP address is received by Google either way, together with the generic search request that Claude builds from the user's query.

**Follow-up: "Do interactive inputs share data with these providers too?"** No. Interactive inputs, another part of Claude's visual and interactive content, don't involve third-party services. The outside providers are tied to specific content: Google Maps for maps and weather, and Bing Image Search for image results.